A technology journalist writing about how security firms pick AI suppliers wants a customer's own words on whether a vendor's attitude toward safety mattered in the sale.

Gunjan Patel, Director of Engineering at Palo Alto Networks, gave such an account in the company's Claude Platform case study. His team had evaluated multiple AI solutions before choosing Claude on Google Cloud, and he said: "Anthropic prioritized safety and security a lot more than other LLMs. They discuss security and safety implications in every meeting. As the largest cybersecurity company, that's a big deal for us." LLMs are large language models, and the comparison is Patel's own assessment as a customer. The journalist can attribute it to him as one of the key reasons his team gave for its choice, together with Claude's coding performance in its evaluation.